Daniel oversees three product teams at a publishing company, each with its own application built on Claude. One team writes careful instructions and gets good results; the others work differently. He wants common standards and even quality across all three.

Shareable prompts in the Anthropic Console are the feature aimed at this. They provide a centralized way to develop, refine and standardize prompts across an organization. Team members can access and collaborate on a shared library of prompts.

According to Anthropic, that library makes it easier to establish best practices and to ensure consistent quality across all of an organization's Claude-powered applications. Daniel can have the careful team share its prompts in the Anthropic Console, where members of the other teams can access them and help refine them.